**Letting `grep` or `write` work outside the working directory**

An agent on a self-hosted SDK worker in Claude Managed Agents (beta) may need to search reference files or save deliverables in a directory that is not under its working directory. The file tools, `read`, `write`, `edit`, `glob` and `grep`, can reach such a place once you list it in the tool execution context, `AgentToolContext`. Leaving a directory off the list does not keep `bash` out of it, as this guardrail is no sandbox. The list is called `allowed_roots` in Python, `allowedRoots` in TypeScript and `AllowedRoots` in Go.